**Sending an explicit null fallback speed from C#, Go, Java or Rust**

Omitting `speed` from a Claude API fallback entry is not the same as sending null: in client-side fallback, a fast mode request retries fast when the field is omitted and at standard speed when it is null. To send the null in Go, pass it as an extra field with `ExtraFields: map[string]any{"speed": nil}`. Java uses an empty optional, `.speed(Optional.empty())`. Rust's value is `Nullable::Null`, and C# sets the property in an initializer: `new BetaFallbackParam(model) { Speed = null }`.